**What was Anthropic trying to improve in Claude Code's Code Review before taking it out of preview?**

Anthropic named three goals for the general availability release of October 15, 2026. It says it made Code Review, the Claude Code feature that checks pull requests, faster, better at finding the bugs that matter, and easier to tune to each individual repository. The company's stated reason is a mismatch in the development process: coding agents keep raising the pace at which teams produce code, while the review step remains a bottleneck that, in Anthropic's words, "hasn't eased."